**Retention and PII questions for production-sourced eval inputs**

Retention and PII (personally identifiable information) questions are mandatory whenever the inputs to an eval of a Claude application are taken from production traffic. Their timing is fixed as well. They are asked and resolved before any data is pulled. Raising them once the input file has already been committed is too late, and leaving them out altogether is the failure mode called ignoring data handling.